An organization bringing Claude to its employees should complete the technical configuration first and launch only afterward. That configuration work, called Technical Setup, is followed by three further stages: Change Management & Launch, then Enablement & Training, and finally Scaling Adoption. Together these make up the four phases of a Claude Enterprise deployment as laid out in the Claude Enterprise Administrator Guide.